**Once the knowledge wiki exists, how do my agents query it? Do they share one long conversation and edit pages as they go?**

They do neither. The knowledge-wiki quickstart in anthropics/claude-quickstarts separates building from asking. After the build has filed a corpus into a wiki of plain markdown in a Claude Managed Agents memory store, the agents that answer questions mount that wiki read-only. Each question gets its own session, so one session corresponds to one question. The answering agents also cite every fact they give, which the wiki supports by keeping provenance on each fact.